An IT specialist at a publishing firm keeps a standard checklist for stubborn integrations: promote the account, widen the app's rights, then unplug everything and plug it back in. He is about to run it on the Claude GitHub App, which won't link to the firm's Claude organization.

The firm has zero data retention (ZDR) enabled for Claude Code, so none of those steps will help. Changing roles on GitHub doesn't fix the failure, changing app permissions on GitHub doesn't fix it, and disconnecting and reconnecting GitHub leaves it in place as well. All three steps miss the cause, which is that linking requires Anthropic to store the organization's GitHub connection and ZDR doesn't allow this. The useful move, if the firm needs GitHub linked, is to contact its Anthropic account team to discuss the ZDR configuration.